**Q: I've used plenty of Claude Code plugins that take actions for me. I assume the Fibtec DocuGen plugin will let me kick off a documentation session and pull down the result. Is that right?**

No, it won't do either. The Fibtec DocuGen plugin for Claude Code is read-only, meaning that it looks up information and does not perform actions. Its listing in the Claude marketplace names four things that are ruled out: "it cannot upload, start, spend or download." Kicking off a session falls under starting, and pulling down a result falls under downloading, so both are outside what the plugin can do. Uploading and spending are excluded in the same way. What you can do with it from Claude Code is check your DocuGen credit and see the status and delivery facts of your documentation sessions.